# Decision Guide: Controlling Invariant Severity in `validate-plugins`

Step 11 of the `validate-plugins` action (anthropics/claude-plugins-community) tests a whole Claude plugin marketplace against hardening rules called invariants. Rules I1–I9 address sorting, duplicate entries, description length bounds, https-only sources, mandatory SHA pins, matching filenames, direct edits, vendored paths that must exist, and shell metacharacters. Four inputs change how violations are treated.

**Should a particular rule warn instead of block?** List its code in `warn-invariants`. Codes in that input are reported as WARN instead of ERROR, and the default is `"I1 I3 I5 I8"`.

**Should warnings fail the run?** Set `fail-on-warnings`, which is `false` by default. It treats warnings from steps 11, 20 and 40 as failures.

**Are unrelated PRs blocked by defects already on the base branch?** Set `scope-errors-to-changed` to `true`; the default is `false`. A per-entry violation (I3–I6, I8–I11) on an entry that the PR did not change then drops from ERROR to WARNING. Two limits apply. The whole-marketplace invariants I1, I2 and I7, which carry no entry name, fall outside this downgrade and always error. And `fail-on-warnings` defeats the downgrade, so enabling both inputs removes the benefit.

**Does a specific plugin have no pinned commit?** Name it in `sha-exempt`, which allows the listed plugins to omit `source.sha`, the field that invariant I5 requires. The exemption covers omission only, and a malformed SHA still fails. Pair it with the same list on `bump-plugin-shas`, the sibling action in that repository that discovers stale external SHAs.